**Q: In Claude.ai I uploaded the instrument-data-to-allotrope skill as a ZIP. For Claude Code, do I just drop that ZIP somewhere?**

Claude Code needs it unzipped. Download the skill's ZIP file, then, on your own computer, extract it into a new folder called `instrument-data-to-allotrope` inside `~/.claude/skills/`. The skill's `SKILL.md` file has to end up at exactly this path:

```
~/.claude/skills/instrument-data-to-allotrope/SKILL.md
```

Compare the location of `SKILL.md` with that path after extracting. If it sits one folder deeper, move the contents up so that it matches. Then start Claude Code and run `/skills` to see whether the lab instrument conversion skill is listed.